Even a combination or compilation of public elements can qualify as a trade secret, a point supported by *Altavion v. Konica Minolta* and the Restatement view, according to Anthropic's infringement-triage skill. Two other flags accompany it when secrecy is tested. One asks whether the information draws independent value, actual or potential, from staying unknown. The other asks whether it is kept from general knowledge, both among the public and among industry participants able to gain economic value from disclosure. The skill belongs to the ip-legal plugin in claude-for-legal.